**Q: Agent calls AWS APIs through AWS MCP. Any record of what it did?**

Yes. CloudTrail logs all API calls made through the AWS MCP Server, the managed server that the Claude marketplace lists as "AWS MCP" and that gives agents access to AWS through MCP (Model Context Protocol). The listing states the purpose directly: "CloudTrail logs all API calls for audit visibility."

To execute AWS API calls in the first place, an agent has to authenticate through your existing IAM credentials. CloudTrail logging is offered alongside two other features of the server's single endpoint, which are CloudWatch metrics and IAM-based access controls.